**Loading code into the engine's child processes**

Some environment variables can get code loaded into a child that the Claude Code engine starts, and ten of them are held out of reach of plugins a person installs. Three begin with `LD_`: `LD_PRELOAD`, `LD_LIBRARY_PATH` and `LD_AUDIT`. Three begin with `DYLD_`: `DYLD_INSERT_LIBRARIES`, `DYLD_LIBRARY_PATH` and `DYLD_FRAMEWORK_PATH`. The remaining four are `BASH_ENV`, `ENV`, `ZDOTDIR` and `NODE_OPTIONS`. Each is pinned on every build by sec-default, the built-in mod that refuses a `user`-tier attempt to set or unset it at `env.set`.